A network administrator at a manufacturing company receives a ticket: the developers' Zoom bot works from home but times out on startup in the office. They ask which ports and domains must be opened.

The Zoom plugin's troubleshooting guide for the Zoom Meeting SDK on Windows ties three symptoms to network problems: the `AUTHRET_NETWORKISSUE` error code, the `MEETING_FAIL_NETWORK_ERR` error code, and timeouts during initialization. It lists these required firewall rules:

- Allow outbound HTTPS (port 443) to `*.zoom.us`.
- Allow outbound HTTPS (port 443) to `*.zoomgov.com`, for government.
- Allow UDP ports 8801-8810 for media.
- The machine is not behind a proxy requiring authentication, or else the proxy is configured.

The administrator compares the office firewall with this list and checks whether the office proxy demands authentication.